`extra.signal` is an AbortSignal available to tool handlers in the MCP TypeScript SDK. It arrives on `extra`, the second argument passed to the handler after the tool's input values. Anthropic's `build-mcp-server` scaffold notes that a handler should check it in long loops so that the work can be cancelled.

```typescript
async ({ query, limit }, extra) => {
  // extra.signal is an AbortSignal — check it in long loops for cancellation
  const results = await upstreamApi.search(query, limit);
  return {
    content: [{ type: "text", text: JSON.stringify(results, null, 2) }],
  };
},
```